Comment in Claude Design lets you ask Claude for a change to a specific part of a design. Click Comment, click the part of the design you mean, and write what you want changed. Make sure Send to Claude is checked, then post the comment. If Claude doesn't respond to it, paste the comment into the chat where the design was made.